**I'm puzzled: my agent fetches a Go module, and `sum.golang.org` answers 404 for some indirect dependency on an obscure domain. It works on my laptop. What's different?**

The sandbox's network mode is the difference. In a Claude Managed Agents (beta) cloud environment with `limited` networking, Go's services fully serve most modules from well-known public hosts such as `github.com`. Any other module, dependencies included, gets reduced service:

- `proxy.golang.org`, the module proxy, returns only versions it has already cached.
- `sum.golang.org`, the checksum service, returns a 404 error, so Go can't add the module to `go.sum`.

A version that is already recorded in `go.sum` needs no checksum lookup, so it avoids the 404. Your failure suggests that this dependency's version isn't in `go.sum` yet.